For architecture material that spans FastAPI, Pydantic v2, JWT and API-key auth, orjson, rate limiting and OpenAPI, the Claude plugin marketplace on claude.com has a plugin whose summary names exactly that set of topics. Someone browsing the marketplace would find it filed in the Engineering, APIs and Code categories. The plugin is called Pyvar Arch API Gateway.